Emitting the WWW-Authenticate header, which a Model Context Protocol (MCP) server sends with a 401 Unauthorized response to point to its protected resource metadata, was made encouraged but not mandatory by SEP-985 (created 2025-07-16). A server for which sending the header is infeasible is not required to send it. The proposal still recommended it, with the wording "Servers SHOULD return the WWW-Authenticate header", because it reduces client complexity and enables future extensibility. SEP-985 is historical, and the current MCP specification is authoritative.